After finishing a reconciliation in Claude Cowork, Olu realizes he gave several corrections along the way about memo wording and how his company matches items. His plan is to save them in a text file and paste them in again next month.

Cowork offers a better route. A plugin skill, such as /journal-entry from the Finance plugin, is a starting point that he can customize with his own practices and expertise. Alternatively, he can save the work he just did as a skill of his own. One prompt covers either option:

```
Make what we've done in this task so far into a skill, or edit the /journal-entry skill with my feedback.
```

It takes a few minutes of conversation, and from then on the skill runs with his standards, so the text file is unnecessary.